**Q: New to this. If an NCR hasn't been approved yet, where does it show up in the counts on the claude-for-manufacturing Quality Register page?**

It goes in the *awaiting approval* count and stays out of the *open* count. In the claude-for-manufacturing plugin, each nonconformance report (NCR) has a row in the quality register, and the Quality Register page is rebuilt from those rows. A row's `status` is `awaiting_approval` while the NCR is not yet `approved`. The quality register record contract says that such a row is counted in *awaiting approval*, not in *open*, and that the row shows the draft state.